A sales team chats with a spreadsheet-analysis bot, and one long conversation suddenly rejects "now chart that by region." The developer's retry loop resends the message five times and collects five 400 errors.

The conversation is a Claude Managed Agents (beta) session that has reached its session budget, the hard dollar ceiling set when it was created. At or over that ceiling, any event that would start new work, `user.message` included, is rejected with a 400 error. The error names the settle events that remain accepted because they only settle work already in progress:

* `user.tool_confirmation`
* `user.tool_result`
* `user.custom_tool_result`
* `user.interrupt`

Retrying can't succeed while the session is at its cap. The developer should update the session, either with a `max_list_cost` strictly greater than its consumed list cost (a cent or more above the reported `usage.list_cost`) or by removing the budget, which can't be undone.